**When the Grants page is visible**

The Grants page and the Grants section in a role's Models tab are available only on Claude Enterprise plans. They appear after Anthropic issues a grant, which is a program given to an organization approved for a verification program. If either one is missing, the organization doesn't have a grant yet, or the user's role can't view it. Contact the Anthropic account team or an Owner of the organization.